**Tunnel OAuth configuration fields that take the route's tunnel hostname**

The Tunnel OAuth configuration of a Claude Enterprise MCP tunnel is set together with an Owner (a person with the Owner or Primary Owner role). Once the authorization server has its own route through the tunnel, put that route's tunnel hostname in **Token endpoint**, and also in **Registration endpoint** if one is used. Members need to connect again after the change. For proof that it took effect, open the proxy's log while someone signs in and check for two things: the incoming token request and the authorization server's reply.